**Q: I tried Claude Code on Bedrock on my own laptop using the wizard and liked it. Now my manager wants the whole team on it. Should I just tell everyone to run the wizard too?**

For a team deployment of Claude Code on Amazon Bedrock, use the manual setup steps instead, and pin your model versions before rolling out. The login wizard is the path for an individual signing in with their own Amazon Bedrock credentials, which is what you did on your laptop.

Manual setup configures Amazon Bedrock through environment variables rather than interactive prompts, so it fits cases such as CI or a scripted enterprise rollout. Its first steps are submitting use case details once per AWS account and configuring AWS credentials.